Budget season has arrived at a software company, and the finance partner asks the platform admin three questions about the teams using Claude in Cowork: how much are they using it, what is it costing, and which tools is it calling on?

Anthropic's Cowork update of February 24, 2026 covered these questions by adding OpenTelemetry support. According to Anthropic, OpenTelemetry support lets admins track usage, costs, and tool activity across their teams, which are the three things the finance partner asked about. It arrived within a suite of updates meant to make plugins, which turn Claude into specialized agents for a role or department, easier to create, use, and manage across an organization. That suite also included the Customize menu and new admin controls over which plugins teams can access.